**Estimating the bill for a nightly log analysis job**

An incident response platform wants to run every customer's firewall logs through a model overnight. The developer's spreadsheet assumes 20 million input tokens and 2 million output tokens per night, and finance wants a smaller total.

Claude Mythos 5, available to organizations verified through Anthropic's verification programs, has a base price of $10 per million input tokens and $50 per million output tokens. At those rates the job costs $200 for input plus $100 for output, or $300 a night.

The Batch API changes the figure. It gives a 50% discount on both input and output for Claude Mythos 5, which works out to $5 and $25 per million tokens. Submitting the same workload as batch requests brings the night to $100 plus $50, or $150. Each output token still costs five times as much as an input token.